While moving a podcast production tool to a new server, a developer realizes the signing secret for its callback endpoint was left behind. His plan is to fetch the endpoint's record from the API and copy the secret out of the response.

That read will not contain it. On Claude Platform on AWS, webhook signing secrets are write-only. The IAM action `aws-external-anthropic:GetWebhook`, which authorizes `GET /v1/webhooks/{id}`, returns webhook metadata and leaves the signing secret out. A role granted `GetWebhook` for an inventory or monitoring tool likewise sees only metadata.

Replacing a secret is a different operation with its own permission: `aws-external-anthropic:RotateWebhookSecret` authorizes `POST /v1/webhooks/{id}/regenerate_signing_secret`.